**Failure cases compared: what sec-default does when `tool.list` goes wrong**

In Claude Code, the built-in sec-default mod hooks `tool.list`, the event that produces the session's tool pool, to keep an organization's tools out of reach of plugins a person installs. The hook matches by name, reads no tool's schema and catches its own errors. Its behaviour under failure depends on what broke.

| What fails | Result |
| --- | --- |
| The managed MCP server file cannot be read | Every `mcp__` tool counts as the organization's, and no addition stands. |
| There is no policy to read, any listing refuses, or a listing has an entry with no name | The organization's listing stands whole. |
| Something fails after the hook has the organization's listing | That listing stands. |
| The organization's listing is unread | The hook refuses, its only refusal case, and the engine keeps the answer that stood. |
| A person's hook crashes the worker or overruns its budget | That hook is skipped and sec-default still answers, since it runs outside the worker, but the answer can be delayed. |
| sec-default's own hook runs out of time | The engine answers without it for that turn and asks again at the next. |

The delay case has a consequence. A turn waits 10 seconds for a raise of the event and then proceeds with the answer that stood. Until the first answer lands, the organization's removals made through sec-default do not stand on that turn, and a person's plugin can cause the delay at each raise. A managed deny rule is unaffected by either timing case, because the engine applies it.

The guard also has a fixed boundary even when nothing fails: it covers the listing alone, so a person's `tool.call` hook still runs above an organization's on a tool that organization added.